**Is there an official place for MCP auth add-ons? I keep finding random community repos and I don't know which one to trust.**

Yes. The official Model Context Protocol (MCP) authorization extensions live in the GitHub repository modelcontextprotocol/ext-auth, at https://github.com/modelcontextprotocol/ext-auth. That repository holds three kinds of material for these extensions: the source code, the specifications and reference implementations. An authorization extension adds a way of authorizing access that goes beyond the core MCP specification. If you are building an MCP client or server and want to see how an extension is defined, or how a working implementation looks, ext-auth is the repository to open.